The MCP SDK Working Group counts the Transports Working Group among its related groups in the Model Context Protocol (MCP) project. The two coordinate on rollout sequencing when transport SEPs land, SEPs being the proposals through which protocol changes are made. The reason for the coordination is that transport implementations make up a substantial part of every MCP SDK.